**Can I enable citations for my main docs but leave them off for a few background snippets in the same Claude API call? The flag is per block, so I figured it'd be fine.**

Although the `citations` object sits on each individual `search_result` block, you can't mix values. These blocks carry your own content for Claude to cite, and every one of them in a request must use the same `citations.enabled` setting: all enabled or all disabled. Keep the default in mind when checking your code. Citations are disabled unless you enable them, so if you want them, put `"citations": {"enabled": true}` on each search result in the request, not just on some.